**Decision guide: is the MCP tunnels quickstart the right starting point?**

*Is the MCP server private?* MCP tunnels on Claude Platform exist for that case. Claude calls the server's tools through the tunnel, and no public port has to be listening.

*Do you have access?* On Claude Platform the feature is a research preview. Submit a request at https://claude.com/form/mcp-tunnels first. Claude Enterprise has separate guidance, titled "MCP tunnels in Claude Enterprise".

*Are you testing or going to production?* For a trial on your own machine, Docker Compose combined with manual credential provisioning is the shortest route. For production, set the quickstart aside and use either "Deploy with Helm" or "Deploy with Docker Compose".

*Does your environment qualify for the local test?*

| Requirement | Detail |
|---|---|
| Containers | Docker and Docker Compose |
| Network | Outbound internet access from the machine |
| Claude Console | A role able to manage MCP tunnels |
| Certificate tooling | OpenSSL, version 1.1.1 or newer |

OpenSSL is already present on macOS and on most Linux distributions. Windows needs a separate installation, and the `openssl` executable has to be found on `PATH`.

*Which workspace should own the tunnel?* Every tunnel is tied to a single workspace, so select the intended one in the sidebar picker before clicking **New tunnel** on the MCP tunnels page at `platform.claude.com/workspaces/default/resources/mcp-tunnels`. The new tunnel also needs a name.

*Should **Set up programmatic access** be enabled?* With manual provisioning, it stays off. You copy the tunnel's domain and token from the Console yourself.